`api.anthropic.com` is a required host for Claude Desktop 3P devices managed through the Enterprise Admin Console. Devices need to reach it at every launch and for as long as Claude Desktop runs. Usage analytics reports go to this host too. The requirement comes in addition to the hosts on the Firewall rules list, which devices also need to reach.